Someone who needs a proposal condensed into an on-brand one-pager, or a rough idea mocked up as a clickable flow for teammates to react to ahead of any written spec, can describe that visual to Claude. Claude produces an initial on-brand version, and the person then keeps refining it, shares it with others, or passes it to another tool. Anthropic calls this product Claude Design, and its product page tells the user, "You're the designer, start to finish."